"What open pull requests are there across all my repositories?" A chat interface built on Claude can handle this question only if Claude has tools that reach GitHub's API. The developer could build those tools from nothing, or could connect the application to a server that already offers GitHub's features as standardized tools. The second route uses the Model Context Protocol (MCP), specifically an MCP Server for GitHub.